A logistics startup is debugging its dispatch assistant. An engineer wants to learn which route sheets were deleted last month and which script keeps browsing the stored file list. He has the organization's Compliance API turned on today and expects the history to fill in.

Neither question gets answered that way. The Compliance API's Activity Feed records Files API uploads, content downloads, and deletions, but only those that happen while the Compliance API is on. Operations from the time it was off are not recorded, and those records cannot be recovered later. Last month's deletions will never appear.

The browsing script stays invisible too, because the Activity Feed does not record listing files or retrieving file metadata. Anyone planning to rely on this audit trail has to turn the Compliance API on first.